# Questions and answers: redacted memory versions

These answers cover `memory_version` objects, the history entries of a memory store, as returned by the beta List Memory Versions endpoint of the Claude API.

**How do I recognize a redacted version?**
Its `redacted_at` field contains an RFC 3339 timestamp. On a version that hasn't been redacted, both `redacted_at` and `redacted_by` are `null`.

**Which fields lose their values?**
Four do: `content`, `path`, `content_size_bytes` and `content_sha256`. They belong to the object's optional fields, along with `created_by`, `redacted_at` and `redacted_by`. The remaining fields are `type` (`"memory_version"`), `id` (`memver_...`), `created_at` (RFC 3339), `memory_id` (`mem_...`), `memory_store_id` (`memstore_...`) and `operation`.

**Can `path` be `null` for another reason?**
No. It records the memory's path at the time of the write, and it is `null` exactly when `redacted_at` is set.

**Does redaction hide the original author?**
It doesn't, because redacting leaves `created_by` unchanged.

**Is that author the responsible party?**
Not necessarily. When `created_by` is a `session_actor`, an agent wrote through the store's filesystem mounted at `/mnt/memory/`. The API key that created the session isn't stored on the version, so you learn who made the change and not who ultimately answers for it. Retrieve the session by its `session_id` to find out more.

**Could an agent have done the redacting?**
Agents lack a redact capability. In practice `redacted_by` is always an `api_actor` (a direct API caller), a `user_actor` (a human) or a `service_account_actor` (a workload authenticated as a service account).